A newly appointed chief executive with no engineering background wants her company to adopt AI and is unsure what her own first step should be. Anthropic put that question to Wain Kellum, CEO of the digital asset management company Canto, in its "Voice of the CEO" interview. His first advice to other CEOs was: "Start by becoming a builder yourself, because you can't lead a change you haven't felt." Kellum had followed it himself. A non-engineer, he started with a simple app, then pursued a version on the Apple App Store with Apple Health integration, using Claude Design, Claude Code, and a browser sidebar. He said this gave him firsthand experience of the new interface for how work gets done and let him see the gap on his own team clearly.